**Q: Where do I see pictures and the complete amenities for a Novasol home in Claude?**

Those details are on the property's card. The Novasol plugin, a Claude marketplace plugin for searching European holiday homes, highlights standout properties among its results. According to the plugin's listing, the highlighting lets you go straight to the card, which holds photos, full amenity lists and booking options. That is more than the ranked carousel of matches surfaces, where you get names, locations, prices, review scores, bedroom counts and pet policies. Seeing booking options on a card is different from booking through the plugin: the listing states that the app does not cover any booking or payment action.